Terminal output is on the screen, but the developer of a chess coaching site isn't sure what a good result looks like. She has just put her agents in standard containers on reserved Kubernetes nodes and started a session.

Three values confirm that self-hosted Claude Managed Agents is running sandboxes under `runc`, the standard container runtime:

- The RuntimeClass named `runc`, which selects the runtime and nodes for sandbox pods, lists `runc` as its handler.
- The session's sandbox pod, found in the namespace `cma` by the label `anthropic.com/role=sandbox`, has `runc` in `.spec.runtimeClassName`.
- That pod's `.spec.nodeName` is one of the reserved sandbox nodes.

These commands display all three:

```bash
kubectl get runtimeclass runc
kubectl -n cma get pods -l anthropic.com/role=sandbox \
  -o custom-columns=NAME:.metadata.name,RUNTIME:.spec.runtimeClassName,NODE:.spec.nodeName
```

The node name deserves attention, because agents' commands under `runc` share the kernel of the node that they run on.